`memory_store.deleted` signals that a memory store in Claude Managed Agents (beta) is gone, including when the store had already been archived before deletion. The deletion cascades to the store's memories and memory versions, yet no per-memory events accompany it. Individual memories and memory versions emit no webhook events under any circumstances. Because no object remains to fetch, a handler should treat this single event as final instead of making the usual `GET` call for the resource.